**`getSharingUserId()` check after listener registration (Zoom plugin, Windows)**

`getSharingUserId()` is a helper in the Zoom plugin's Windows Meeting SDK screen share capture example, published in anthropics/knowledge-work-plugins. It returns the ID of the first user who is sharing, or 0 when no one is. Inside `onInMeeting()`, once the share event listener has been registered, the example calls this helper to see whether a share is already under way. A nonzero result leads straight to `startShareCapture()`.

```cpp
// Check if someone is already sharing
unsigned int sharingUser = getSharingUserId();
if (sharingUser != 0) {
    startShareCapture();
}
```